**The Blaxel Plugin: Skills for the Command Line and for Sandboxes**

Blaxel is a plugin in the Claude plugin marketplace, listed at claude.com/marketplace/plugins/blaxel. Its listing describes it as a set of "Blaxel agent skills for building and deploying AI workloads." The plugin contains two skills, each with its own identifier: blaxel-sdk, called the Blaxel SDK skill, and blaxel-cli, called the Blaxel CLI skill.

The blaxel-cli skill is the command-line half of the plugin. It manages Blaxel resources through the bl CLI, where CLI stands for command-line interface. Four kinds of resources can be deployed with it: agents, sandboxes, jobs and MCP (Model Context Protocol) servers. The skill also handles one piece of setup, since it installs the Blaxel CLI when that tool is not already present.

The blaxel-sdk skill begins from a different task, the creation of cloud sandboxes. The listing identifies these sandboxes as microVMs and names three purposes for them. A sandbox can be created to run code, to start dev servers (development servers), and to generate live preview URLs.

Sandboxes therefore appear in the descriptions of both skills. Under blaxel-cli they are one of four things that can be deployed from the command line with bl. Under blaxel-sdk they are the leading use case, and the skill is meant to be used when a cloud sandbox is being created for code execution, a dev server or a live preview URL.